`recording:read`, `recording:write` and `recording:master` are the three Zoom recording scopes named in the scopes reference of the Zoom plugin for Claude (anthropics/knowledge-work-plugins). As OAuth permissions, `recording:read` lets an app view and download recordings, `recording:write` lets it delete recordings, and `recording:master` gives full recording access. The admin versions, reaching all account users, are `recording:read:admin`, `recording:write:admin` and `recording:master:admin`.